**The marketplace validation endpoints are POSTs, so I need a write key, and each call gets logged as activity. Correct?**

Neither holds. In the Claude Enterprise Plugins API, `validate_repository` and `validate_archive` accept an Enterprise Admin API key with either `read:plugins` or `write:plugins`, so a read key for plugins is enough. A key that has only `read:org_audit` or `read:compliance_org_data` cannot call them.

A validation counts as a read for rate limiting, and it records nothing on the Activity Feed. There is also an extra limit to plan around: the two endpoints together allow 10 validations a minute for each organization. Since that allowance is shared, alternating between repository and archive validation does not give you more calls.